Hoping to register every plugin catalog on the company's git host at once, a platform engineer put a host-matching rule into Claude Code's `extraKnownMarketplaces` setting. It failed with `Unsupported marketplace source type`.

In `extraKnownMarketplaces` you write a marketplace source, the object that says where to fetch a `marketplace.json`. Six types load there: `url`, `github`, `git`, `file`, `directory`, and `settings`. The types `skills-dir`, `hostPattern`, and `pathPattern` fail with the error he saw. They work in the policy lists `strictKnownMarketplaces` (allowlist) and `blockedMarketplaces` (blocklist).

He should name each catalog with a type that loads:

```json
{
  "source": "github",
  "repo": "acme/plugins"
}
```

The command line offers no way around this. `claude plugin marketplace add` never produces `npm`, `settings`, `skills-dir`, `hostPattern`, or `pathPattern` sources.